**Latency, consistency and testability when an LLM does the math**

Latency, consistency and testability problems surfaced when a large language model (LLM) was given the math in an airline refund fee calculation. How these three issues were solved was the announced subject of a talk at Code with Claude. The listing on claude.com named Myrealtrip and AICX as the ones who would share their solutions, with the refund fee calculation serving as their case study.